**User and billing roles are read-only for agents in Terraform**

The user and billing roles sit below developer, and a login carries its owner's role into the Anthropic Terraform provider. On the Claude API, such a login can read Claude Managed Agents agents, deployments, vaults, vault credentials and environments, but the API refuses attempts to create, change or destroy them. Writing takes at least a developer role, held either in the organization or in the workspace the login acts in. In that workspace, Workspace Limited Developer qualifies.